**SEP-2549 already gives MCP lists a TTL. Isn't that enough to make caching safe without touching sessions?**

Not by itself. SEP-2567, the Model Context Protocol proposal created on 2026-03-11, stated that clients can cache list endpoints and invalidate them on an explicit signal if those lists depend only on the server deployment and the authenticated principal (the identity making the request). SEP-2549 specifies that signal: a time-to-live (TTL) advertised by the server, plus `notifications/*/list_changed`. Its caching model, however, is sound only if a list does not also vary per session. Removing sessions, which SEP-2567 did, eliminates that extra source of variation and makes the SEP-2549 model safe. A subagent can then inherit its parent's cached lists.